Lena is a freelance journalist writing about how AI companies respond when authorities ask for large sweeps of user data. She uses Claude herself and wants to describe accurately what Anthropic does with a demand that covers far too much or fails to say clearly what it seeks.

Under Anthropic's policy for handling governmental requests for user information, Anthropic may reject requests that are overly broad or vague. This sits alongside a review step, since Anthropic evaluates each request to make sure that it is legally valid.

For her article, the wording matters. The policy says that Anthropic "may" reject such requests, so Lena should report it as an option that Anthropic keeps and avoid stating that every broad or vague request is refused.